**When Claude refuses to load my embedded website for our directory-listed connector, what error does the user see? I want to match the wording in our help docs.**

There's no error wording to match. When Claude blocks an embedded site's origin for a directory connector (one with a listing in the Connectors Directory), the MCP App's view opens as usual, the `<iframe>` doesn't show the site, and Claude shows no message.

That leaves the explanation to you, so build a fallback into the view. This applies when a Verified listing doesn't allow the origin, and under a Community listing, where Claude blocks the origin. After `app.connect()` resolves, your view's script can read the origins Claude allowed:

```js
app.getHostCapabilities()?.sandbox?.csp?.frameDomains
```

Show the fallback if that list is empty or doesn't cover your site's origin.